Phone number detail in Zoom's "Number Management" is reached through classic OAuth scopes that differ by action and by account. Viewing all phone number detail corresponds to `number_management_numbers:read:admin`, and managing phone number detail corresponds to `number_management_numbers:write:admin`. For a sub account's numbers, both viewing and managing are described under `number_management_numbers:read:master`, despite `read` in its name. The Zoom plugin for Claude in anthropics/knowledge-work-plugins lists these among its Number Management scopes.